A DevSecOps lead at a gaming studio tracks risk in everything that goes into the software his team ships. Claude is now part of how the team works, yet its use sits outside that picture, and he reviews it only through occasional conversations with developers.

Safeguard is the integration built around this angle. It connects to the Claude Compliance API, which lets security platforms monitor Claude activity, and watches Claude usage as part of AI-native software supply chain security. It surfaces vulnerabilities and risks with AI-driven remediation across the lifecycle.

Claude Enterprise plans and Claude Platform customers can use the Compliance API, but prompts and model responses are not available through it for Claude Platform. On Claude Enterprise, the Primary Owner alone enables it under Organization settings > API. He then obtains an access key and follows the Safeguard setup guide.